**Programs**, in Anthropic's Verification Portal, is where a Claude Platform vendor's customers (end customers) find the form for requesting zero data retention (ZDR) on Covered Models. That form is the Enterprise Frontier Safeguards application. End customers fill it in even when ZDR is the only thing they need, so the name of the application doesn't mean they've opened the wrong one.